**Shape of a base64 PDF document block in the Claude API**

A base64 PDF document block in the Claude API has `"type"` set to `"document"` and a nested `"source"` object describing the file. Inside `source` are three fields: `"type"` is `"base64"`, `"media_type"` is `"application/pdf"`, and `"data"` holds the base64-encoded PDF as a string. As a Python dictionary for the Anthropic Python SDK, with the encoded file in `base64_string`:

```python
{"type": "document", "source": {"type": "base64", "media_type": "application/pdf", "data": base64_string}}
```